A frontend developer has a script that asks Claude Code to write small utilities, and she needs them in TypeScript every time. She begins drafting a whole new system prompt and gets stuck rewriting guidance on how to use tools.

An append flag is the right fit, since Claude should remain a coding assistant that also follows her extra rule. Claude Code offers `--append-system-prompt` for inline text and `--append-system-prompt-file` for a file's contents:

```bash
claude -p --append-system-prompt "Always use TypeScript" "Write a date formatting helper"
```

Appending preserves the default tool guidance, safety instructions, and coding conventions, so she supplies only what differs. The same choice applies to per-invocation instructions, output formatting, and domain context for a script that uses `-p`, the flag that prints a response without interactive mode.